Nadia runs a platform team with three wishes for its Model Context Protocol (MCP) servers: check and rewrite tool calls as they pass through, offer clients several flavors of one server, and describe tools' actions more richly. Before inventing private schemes, she asks whether the community is already working on these.

Three Experimental extension repositories in the MCP GitHub organization match her list. `experimental-ext-interceptors` covers intercepting, validating and transforming operations such as tool calls and resource reads. `experimental-ext-variants` lets a server expose several variants of itself for a client to choose from. `experimental-ext-tool-annotations` holds draft tool annotations for action metadata and trust.

All three are Experimental, the earliest extension stage, so the designs may change without notice or disappear. If her team implements one, it should pin to a tag or commit, because two revisions need not be compatible.